**Q: Can I have Claude Haiku 5.5 compact really early, say at 30,000 tokens?**

Not with compaction at a token threshold on the Messages API. That feature summarizes the conversation once the prompt reaches a size called the trigger, and as tested on Claude Haiku 5.5, the lowest allowed trigger is 50,000 tokens. A value of 30,000 falls below that floor. The default trigger is 150,000 tokens. Anthropic's October 21, 2026 test on Claude Haiku 5.5 ran both of those settings plus 90,000 tokens, in sessions of 45 requests. Going to the minimum gained little over the middle setting there: a session cost $0.075 USD at 50,000, $0.082 USD at 90,000, and $0.272 USD at the default.